CargoAi is a plugin listed in the Claude marketplace, at claude.com/marketplace/plugins/cargoai. Its tagline reads "Instant air cargo rates, quotes & tracking". The listing describes two basic activities that CargoAi makes possible inside a conversation with Claude: browsing air cargo rates and tracking air cargo, both done directly from Claude.